**`action` on `parent_organization_centralized_management_setup_updated`**

The `action` field says how a parent organization's Centralized Management setup changed. It appears on this activity in the Claude Compliance API feed (`GET /v1/compliance/activities`) and has ten possible values:

- `abandoned`
- `child_joined`
- `completed`
- `force_approved`
- `nominee_added`
- `nominee_removed`
- `nominee_role_changed`
- `restarted`
- `started`
- `unspecified`

The three `nominee_` values concern the setup's proposed administrators.